A threat analyst suspects that much attacker behavior in his company's systems would trigger no alert at all. Writing and adjusting alerts for every system by hand would take months, so he looks for evidence that automation can close the gap.

Artemis, a cybersecurity startup that built its protection platform on Claude, addresses this with environment-specific detections, meaning alerts fitted to one customer's own environment rather than generic rules. Anthropic's case study on Artemis reports a 90% increase in detection coverage with Claude. The detections behind that number are built and tuned automatically, and they are in place from day one. For the analyst, the relevant claim is that both the building and the tuning happen without his writing each rule, according to the case study.